The playbook check is one of the legal artifacts described on Anthropic's Claude for legal teams page (claude.com/solutions/legal). Legal artifacts are ready-made templates that a team can edit to make its own. In this one, the user attaches a playbook together with the contracts to be checked. Claude then gives every clause one of four marks: standard, fallback, deviation, or missing. The quoted contract wording appears beside the team's position, and any item that needs sign-off goes to the right approver.